**Poptin plugin for Claude: drafting and sending email**

The Poptin plugin for Claude, listed in the Claude marketplace as "Email Marketing & Pop Ups - Poptin", supports several steps of preparing an email campaign. According to its listing, users can draft newsletters or promotional emails, choose an email template, and preview exactly who can receive each campaign. Sending is not left to run unattended: the listing states that the user approves each send or schedule.